**Three timesheet sources in payroll-prep, compared**

The payroll-prep skill belongs to the small-business plugin in Anthropic's anthropics/knowledge-work-plugins repository. It can draw timesheets from three places, and in each case it totals regular, overtime and PTO hours by person. A staged run waits for the owner's line-by-line approval before money moves.

**Gusto** is a connected source from which the skill pulls hours, leave, balances and rates, each through its own tool.

**QuickBooks Payroll** counts as a first-class source, not a fallback. It holds the full roster with pay type, rate and frequency, employment status and PTO policy balances. It also holds the pay schedule and the last completed run, with each employee's gross pay, hours and tax lines. Where hours came from a timesheet, the record says so. Two cautions apply to this source in particular. Employment status is stored separately from the active flag, so a person marked active can still be not-on-payroll or on paid leave, and both fields have to be read. One employee can also hold a dozen or more pay rates, most at zero hours, so totals come from the rate that has hours against it and not from the first one listed.

**An upload** serves businesses that have neither connector. A spreadsheet, a CSV or a photographed paper timesheet is a fully supported path. Its result is a validated run sheet that the owner keys into their payroll provider, and the skill counts that as a complete outcome.

Whichever source is used, the data ends up in one shape, a single row per person per day. Each row records the date, in, out, break, regular hours, overtime hours and PTO, plus the job or class if the business tracks labor to jobs.